**What does `async_tools` do on a deployment, and should I set it?**

*Hi all, I keep seeing an `async_tools` line in examples of Claude Managed Agents scheduled deployments. I'm creating my first one and would rather not paste things I don't understand. Needed?*

Set it on new deployments. The value is:

```json
"async_tools": {"type": "enabled"}
```

A scheduled deployment (beta) creates a session each time its cron schedule fires, and this setting gives each of those sessions async tools. The practical consequence is on your side: async tools change how a client answers calls, so check any client code that responds to calls from those sessions. In the Python SDK, the argument to `client.beta.deployments.create` is `async_tools={"type": "enabled"}`.